The finance manager at a logistics company, Mei-Ling, pays her vendors from the company's bank account. Her developers build on the Claude API, the account is billed by monthly invoice, and she would like to stop running those invoices through a corporate card.

ACH bank transfer fits her case. For API accounts on monthly invoicing, Anthropic accepts ACH bank transfers in addition to credit cards and debit cards. Mei-Ling's company meets both parts of that condition: it has an API account, and the account is on monthly invoicing. She can therefore pay by ACH transfer or continue with a card.

The condition matters if colleagues ask about other purchases. Credit and debit cards are accepted for all Claude purchases, while ACH is accepted for API accounts on monthly invoicing. Third-party payment processors such as PayPal or Venmo are not accepted by Anthropic.